Usage tiers on Claude Platform get a floor when a Claude Console organization is linked to an eligible Claude Max, Ultra, or Team plan. Such an organization moves up to at least the Start tier, and to at least the Build tier if its monthly credits are over $200 USD. Claiming the credits has no further effect on the tier, and they aren't counted toward reaching a higher one.